When someone leaves a team partway through a paid period, the seat they held can be handed to a different person, but no money comes back to the organization at that point. That is how the Claude Team plan treats member removal. Whether the plan is billed monthly or annually, the vacated seat opens up for reassignment, and there is no immediate refund or credit.